An operations engineer at a brewery watches the logs of the tunnel that links Claude to a fermentation monitor. A handshake error appears, and the engineer needs to know whether to wake anyone up.

For an MCP tunnel in Claude Enterprise, the answer depends on how often the proxy logs `tls handshake failed`. One line during a reconnect is expected. A line on every request signals that Anthropic is rejecting the proxy's certificate, and four causes need checking:

1. The certificate authority (CA) isn't active on the tunnel.
2. The name of the route contains an underscore.
3. The server certificate has expired.
4. A certificate that the organization supplied itself misses a requirement.

The engineer compares the error lines with the requests. A lone line alongside a reconnect needs no action, while a per-request pattern means going through all four.